**Files API as one of two data paths for a session**

The Files API carries data into and out of a session on a self-hosted Claude Managed Agents server. It's one of two paths, and the other is the working directory of the session's sandbox. Each path works in both directions: data can reach the session through it, and data can leave the session through it. An application on a self-hosted server moves its inputs and outputs over these two channels.